**Last I heard, computer use was beta everywhere. Still the case on Anthropic-managed Claude on Google Cloud?**

On Claude Models on Google Cloud (Anthropic managed), the computer use tool is offered without a beta label. The same holds for the browser use tool and the memory tool. The beta label sits on their helpers instead: the browser and computer use SDK toolsets are in beta, and so are the memory tool helpers. The advisor tool is in beta as well. An app that uses the computer use tool directly is on a non-beta feature, while one built on the SDK toolsets depends on a beta feature. To see which Claude models support each tool, read the **Availability** section of that tool's page.